Printing Claude's words as they stream in requires picking out the events that carry text. With the Anthropic Go SDK, `.AsAny()` exposes the concrete type at two levels. The outer level identifies an `anthropic.ContentBlockDeltaEvent`, and the inner level checks whether its delta is an `anthropic.TextDelta`. The `stream` variable was returned by `client.Messages.NewStreaming`:

```go
for stream.Next() {
	event := stream.Current()
	switch eventVariant := event.AsAny().(type) {
	case anthropic.ContentBlockDeltaEvent:
		switch deltaVariant := eventVariant.Delta.AsAny().(type) {
		case anthropic.TextDelta:
			print(deltaVariant.Text)
		}
	}
}
```